**`search_result_location` citations do not depend on the delivery method**

`search_result_location` citations appear in a Claude Messages API response whether the `search_result` blocks came back from a custom tool or sat directly in the user message. A supported model such as `claude-sonnet-5-5` adds them unprompted when it uses a result's information, provided `citations.enabled` is `true`, since the default is off. A prompt that asks for only JSON might produce few or no citations. In Managed Agents, `agent.message` events carry no citations.